# How to move a device with a managed profile to the Enterprise Admin Console

A managed profile is configuration that an administrator places on a device for Claude Desktop. It takes one of three forms: a configuration profile on macOS, a registry policy on Windows, or the file `/etc/claude-desktop/managed-settings.json` on Linux. When the profile sets any key outside the group called app-behavior keys, the device runs on the profile's configuration until its user moves it to the console. Administrators can prevent that move, or allow it only for their organization.

The move needs Claude Desktop 2.37337.0 or later.

1. **Leave the profile's configuration.** This step applies if the profile sets an inference provider or bootstrap keys. Open the account menu, choose **Log out**, and then choose **Or sign in with Claude.ai**.
2. **Sign in** to the organization.
3. **Finish the switch.** If the app asks **Which organization do you want to work in?**, choose the organization. If it doesn't, restart the app when it asks for a restart.

**If step 1 shows no "Or sign in with Claude.ai" option**, the administrator makes these removals: `deploymentMode` from the profile, and `disableDeploymentModeChooser` from the profile and also from the bootstrap server's response.

**After the move.** Later launches open the console's configuration, and that continues until the user signs out or switches away. Redeploying the same profile doesn't pull the device back. Going back takes the separate procedure for returning a fleet to MDM, which for MDM or bootstrap delivery means deploying the earlier profile with `deploymentMode` set to `3p` and `disableDeploymentModeChooser` set to `true`.